**Q: Claude Duet handles my meeting prep nicely, so I was going to lean on it for my personal life too, like booking tickets. Will it be just as good?**

Expect it to be somewhat weaker there. The core functionality of Claude Duet (research preview), the proactive agent you message like a coworker, was built around work. During the research preview, it isn't quite as strong at personal errands, such as booking tickets. Work requests match its design more closely, for example drafting replies to waiting emails, preparing a one-page brief before a meeting, or chasing overdue invoices. If an errand leads to an approval request, such as one for a purchase, read it before you tap it.